**Q: My design gives one session a dozen separate memory stores, one per topic. Will Managed Agents allow that?**

No. Claude Managed Agents (beta) supports at most 8 memory stores for each session, so twelve is over the limit. Topic alone is also a weak reason to split. A memory store is a collection of text documents addressed by path, so several topics can live in one store under different directories, such as `/billing/` and `/deploys/`.

Use separate stores when parts of memory have different owners or different access rules. For example, conventions that the agent only consults can be attached as `read_only`, while its working notes go in a `read_write` store. All of them are listed in the `resources` array at session creation.